**A `TypeError` on start-up after upgrading to Anthropic Python SDK v1**

Chloe runs a nightly job that tags photos for a museum archive. After the Anthropic Python SDK went from `0.x` to v1, the job crashes with a `TypeError` on the line that creates the client, before any request goes out. That line passes her own `httpx.Client` as `http_client=`.

Version 1 is built on `httpx2`, a drop-in fork of `httpx`. Handing it an `httpx.Client` or `httpx.AsyncClient` from the old package as `http_client=` raises a `TypeError` at construction time, so this particular mistake cannot fail silently.

The client object has to come from the new package, and aliasing the import does that:

```python
import httpx2 as httpx
from anthropic import Anthropic

client = Anthropic(http_client=httpx.Client())
```

The SDK's own `DefaultHttpxClient` is another option, as it already points at `httpx2`.